**Q: I've heard quant teams using Claude Code aren't just running one assistant anymore and that some have whole groups of agents working on signals. Is that right?**

That matches Anthropic's account. Its guide "The AI Investment Firm" says quantitative researchers increasingly run fleets of agents that generate, implement, and score signals. The guide presents this alongside two more direct ways of working. Researchers use Claude Code against their firm's internal libraries and backtesters, the tools that test a signal on historical data. They also hand Claude Code papers to replicate. The word "increasingly" matters, since the guide describes fleets of agents as a growing practice among researchers and does not say that every team works this way.